"Take a look at our evals and help us figure things out," wrote a busy engineering lead, leaving it unclear whether he wanted the tests checked or the models compared. Anthropic's eval-audit-and-sweep skill, part of the anthropics/cwc-workshops repository, has a rule for this case. The skill has two phases: Phase 1 audits an existing eval for reliability issues, and Phase 2 sweeps it across models and parameters to produce a recommendation. When the user asks for both, or when the request is ambiguous, Claude is told to run Phase 1 first. The skill gives its reason in a parenthesis: "a sweep over a broken eval produces misleading numbers." The lead's vague message therefore starts with the audit, and so would an explicit request for both phases.